The `type` attribute on `claude_code.token.usage`, the token metric that Claude Code exports through OpenTelemetry, sorts tokens into four values: `"input"`, `"output"`, `"cacheRead"` and `"cacheCreation"`. Tokens read from or written to the prompt cache are left out of `"input"`. Reads are counted under `"cacheRead"` and writes under `"cacheCreation"`. That last value combines cache writes with the five-minute lifetime and cache writes with the one-hour lifetime into a single count.